Mirela writes firmware and has twenty years of muscle memory for certain key combinations. A few of Claude Code's default shortcuts clash with her habits, and she assumed she would have to live with them.

Claude Code's keyboard shortcuts are customizable. They are controlled by a keybindings configuration file at `~/.claude/keybindings.json`. Mirela doesn't need to create it by hand: typing `/keybindings` inside Claude Code creates the file, or opens it if it already exists.

She can also experiment in the middle of a working session. Claude Code detects changes to the keybindings file automatically and applies them without a restart. She edits a shortcut, saves the file, returns to her open session and presses the new key to see whether it suits her.